# What a CI investigation looks at: a test fixture from oncall-kit

The On-Call Kit, published in Anthropic's GitHub repository anthropics/oncall-kit, puts Claude in a team's incident channel. When an alert fires, Claude investigates and posts a first-pass diagnosis, and a human decides what to do. The repository is a reference implementation that is not maintained and does not accept contributions.

The kit's skills are markdown instruction files that each tell Claude how to do one job. They name no vendor and refer instead to capabilities such as the metrics source, the log store, the pager and the code host. A generated file, `STACK.md`, maps each capability to the tool that a channel has connected.

One of the repository's files, `test-fixtures/corpus/threads/INC-2011.md`, shows the kinds of evidence that a CI (continuous integration) investigation draws on. It is an invented thread, labeled as fictional and as a test fixture, in which a responder named Priya Shah handles a `ci-failure-rate` alert. Each step answers a different question.

| Question | What the responder does |
|---|---|
| How wide is the problem? | Compares failure rate by pipeline over 6h with yesterday, using `sum(ci.test.failures) by (pipeline)` |
| What changed recently? | Checks the releases feed and merges to `ci/` paths in the last 2h |
| What does a failure say? | Reads one full failure log from the log store, not just the summary |

After these three checks, the thread names a root cause, an environment regression from a runner image update, and notes that this is the second time. The fix is to pin the image. Shah does not close the incident in the message that names the fix. The resolution comes in a separate message, marked `[+26m]`, once the metrics have returned to baseline.